The `cdk_stack` element of `BUILD_PLAN_TEMPLATE.md`, in the archived anthropics/riv2025-long-horizon-coding-agent-demo repository, is where a build plan defines the AWS resources that the CDK stack should create. It lists API Gateway (HTTP API or REST API), Lambda functions with their handlers and routes, database tables (DynamoDB tables, GSIs, or RDS instances), S3 buckets if needed beyond the preview bucket, IAM roles and policies, and any other AWS resources. The demo's agent writes the result as `infrastructure/lib/{project}-stack.ts`, so the description needs enough detail to implement the full stack.